A request that already caches its prompt with `cache_control(CacheControl::ephemeral())` can be switched to a 1-hour cache lifetime by changing only the argument. In the Rust SDK for the Claude API (the `anthropic` crate, in beta), the replacement is built with `CacheControlEphemeral::new()`, and its `ttl` (time to live) setter receives `CacheControlEphemeralTtl::OneHour`.

```rust
let params = params
    .cache_control(CacheControlEphemeral::new().ttl(CacheControlEphemeralTtl::OneHour));
```